A freelancer maintains a tour-description writer for a kayak-rental business. Production runs on Amazon Bedrock with Claude Sonnet 4.5 and works fine. For quick experiments on a laptop, she calls the Claude API directly with `claude-sonnet-4-5-20250929`, and in December 2026 those experiments stop working.

Claude Sonnet 4.5 was retired on Nov 30, 2026 on the Claude API, Claude Platform on AWS, Claude Models on Google Cloud (Anthropic managed) and Microsoft Foundry. Amazon Bedrock sets its own schedule, and its `bedrock-runtime` still serves the model. That explains why production is unaffected while the laptop script fails.

To test against the model that production uses, she runs her experiments through `bedrock-runtime` as well. To keep experimenting on the Claude API, she needs a model that is served there, such as the current Sonnet, Claude Sonnet 5.6 (`claude-sonnet-5-6`).